**One authorization server, two body formats**

A connector that supports dynamic client registration receives request bodies from Claude in two formats, so a single body parser may not cover its OAuth routes. Token exchanges and refreshes reach `/token` as `application/x-www-form-urlencoded`. Registration, the step in which Claude signs up as an OAuth client, follows RFC 7591 section 3.1 instead and uses `application/json`. The endpoint that needs the JSON parser is `/register`.